**Adding an organization-owned Plugin through the Claude API**

An organization that wants a new Plugin of its own uploads the files for the first version to `POST /v1/organizations/plugins`, and the Plugin and that initial version are created together. Looking the Plugin up afterward by its ID is done with `GET /v1/organizations/plugins/{plugin_id}`. The Claude API's beta Organization reference names these operations Create Plugin and Get Plugin.